**Switching effort mid-conversation without losing the prompt cache**

A long Claude conversation may need one effort level early on and a different one later, while the developer still wants cache hits on the prefix already sent. The way to get both is to leave the request's top-level effort value alone and carry the new level in a `system` message, which governs later turns. The cached prefix then continues to match. On the Claude API this technique is called per-message effort, and it is in beta on select models.